Sometimes a Claude API request needs a tool call from Claude without dictating which of the provided tools gets used. The option for that rule is the `any` type of the `tool_choice` parameter, written this way as an argument to `client.messages.create` in the Anthropic Python SDK:

```python
tool_choice={"type": "any"}
```

Model support matters here. A request that forces tool use returns a 400 on Claude Opus 5.5, Claude Sonnet 5.5, and Claude Fable 5.1, whereas it works on Claude Haiku 5.5 (`claude-haiku-5-5`). For the three rejecting models, use `{"type": "auto"}` with an explicit instruction naming the tool, add `"strict": true` to the tool definition, or use structured outputs (`output_config.format`).